**Q: Two artifacts, identical dashboard title. Which one does Claude for Manufacturing pick?**

A: The stored URL decides first. Under the plugin's live-dashboard rules, if the `## Dashboards` line on the Open work page names one of the two artifacts, the skill uses that one. When no URL is stored, the skill chooses the artifact that was updated most recently and lists both URLs in the run output. The reason is that an unattended run has nobody to ask which dashboard is correct, so instead of stopping to ask, it states which one it used.